Quick, Standard, and Deep are the three review levels a team can assign, repository by repository, to Anthropic's pull request reviewer. That reviewer examines a pull request in depth against the codebase, looking through multiple lenses. Before its findings appear on the pull request, they are gathered, adversarially verified, and sorted into categories. The feature is Code Review, one of the three parts of Claude Ship.